**A thread pool is the wrong fit for browser calls**

Handing all tool calls from one response to concurrent workers is unsafe when they come from Claude's browser use tool (`browser_toolset_20260801`). Reading a page before the navigation to it has run would describe the wrong page. Calls later in a turn usually assume that the ones ahead of them have already happened, so your application executes them one by one, in the sequence of the response. The term for such a multi-call turn is a batch action.